**Questions and answers: tokens, access, and Claude Code watches on GitLab, Bitbucket, and Azure DevOps**

A watch is Claude's follow-up work on a pull request or merge request, begun by `/ship` or `/steward` in Claude Code.

*`/ship` printed `refused access to this repository`. What now?*
Your saved token needs replacing. The same goes for `rejected your token`, `rejected your sign-in`, `refused git's saved`, and `refused your saved sign-in`. Follow the steps under the message, or type `/steward` to get them, then retype the command that first printed it.

*Can a token cause `Watch its comments yourself`?*
On bitbucket.org, a token missing a scope is one cause. Type `/steward` again in a terminal, with the arguments you used earlier, and paste a new token if asked.

*How do I find out why `Claude can't see checks or comments on` appeared?*
Claude Code couldn't use the host's web API at the start of the watch. `/ship terms` may give the cause. If it does, fix it and retype `/steward` with your earlier arguments. On another kind of host, such as Gitea, follow checks and comments yourself.

*Why does Claude skip one reviewer in my private repository?*
On bitbucket.org or Azure DevOps, allow that reviewer.

*My session doesn't get `/ship`'s commit and push. Can its limited watch still read checks?*
It can read checks and new comments on gitlab.com, bitbucket.org, and dev.azure.com. Create a token on the host and save it in git, use a terminal session and an HTTPS remote, and have the pull request open at the start. This doesn't work if the HIPAA configuration is applied or `CLAUDE_CODE_DISABLE_NONESSENTIAL_TRAFFIC` is set.